An escalated support issue can go to one of five destinations. It may move up to L2 Support (senior support and technical support specialists), or it may go to Engineering, Product, Security, or Leadership. Deciding among them is the job of the "Determine Escalation Target" step, which Claude carries out when running the customer-escalation skill from Anthropic's customer-support plugin.